The event type `user_profile.enforcement_action_resolved`, in the Claude API's organization webhooks beta, covers two of the three ways an enforcement action (a restriction or ban) on a user profile can end. It is defined to trigger when Anthropic resolves the action or when the action's `expires_at` time passes. The third way, deleting the profile, ends its open actions with no such event. Anthropic doesn't send this event type at present, since delivery isn't live.